**A background job is still running when the summary arrives**

An agent using async tools on the Claude API starts a long job, and threshold compaction (beta) pauses before it ends. Trimming to the summary plus three messages would be wrong here, because the call needs the original messages. The same holds when one of those three messages has a `tool_result` answering a call from before them. In both situations the app leaves its list intact, adds the response and continues the request. Otherwise Anthropic's keep-recent-turns example applies: the prior exchange and current user message follow `{"role": "assistant", "content": [compaction_block]}`.